**Getting 403 on the Claude compliance session endpoints. My key starts with `sk-ant-admin01-`. Why?**

That prefix marks an Admin API key, and Admin API keys are not accepted here. The Compliance API has two families of session endpoints, local (`/v1/compliance/apps/sessions/local`) and remote (`/v1/compliance/apps/sessions/remote`), and a call to either family authenticated with an `sk-ant-admin01-...` key returns 403 Forbidden.

Switch to a Compliance Access Key that has the `read:compliance_user_data` scope. The endpoints are also limited to Claude Enterprise organizations. Once you are authenticated, keep in mind that both families are read-only: you can list sessions and retrieve their transcripts, but you cannot change anything through them.